`user.interrupt` is the event that stops a running Managed Agents session on Claude Models on Google Cloud (Anthropic managed). Send it to the session by itself, without other events alongside it. After the session reaches `idle`, it can be archived or deleted. An explicit stop is needed because access is checked when the session is created, so revoking an identity's access leaves it running.